Priya runs operations for a logistics company, and on Monday her director asked how much each of the team's skills had been used last Friday. She wanted the numbers broken out skill by skill for that one day.

The Claude API has a beta endpoint for this in its organization analytics group, called Get Skill Usage:

```
GET /v1/organizations/analytics/skills
```

It fits her question because it reports usage per skill for a given day, which is the breakdown her director wanted. The results use cursor-based pagination, meaning they come back in pages and a cursor marks where the next page begins. To see Friday's complete picture, Priya's script needs to follow the cursor through every page, not stop after the first response.